**I queried rate limits for our staging workspace and got far fewer rows than the org has. Am I missing a flag?**

That shorter list is the default behavior. In the Rate Limits API, part of Claude's Admin API, `/v1/organizations/workspaces/{workspace_id}/rate_limits` reports the overrides configured on that one workspace and nothing more. An override is a limit value stored on the workspace itself, and whatever isn't overridden comes from the organization.

The flag you want is the query parameter `include_inherited=true`, which adds the values that the workspace inherits from the organization. In the Python SDK it is a keyword argument:

```python
import anthropic

client = anthropic.Anthropic()

rate_limits = client.organization.workspaces.rate_limits.list(
    "wrkspc_01JwQvzr7rXLA5AGx3HKfFUJ",
    include_inherited=True,
)
```